The web fetch tool and v2 of the code execution tool both launched in beta on the Claude Platform in September 2025. Code execution v2 came first, on September 2. It replaced the original Python-only tool and brought Bash command execution along with direct file manipulation. Web fetch followed on September 10 and allowed Claude to retrieve the full content of specified webpages and PDF documents.